**Q: When a user interrupts my chat app, which is built on the TypeScript Agent SDK, the last reply sometimes stops halfway through a word. How do I detect that so I can label it as cut off?**

Check the `aborted` field on `SDKAssistantMessage`. It is `true` when an interrupt or abort truncated the message before the stream completed. Such a message has no `stop_reason`, and its content may end mid-word, which is what you're seeing.

On normally completed messages the field is absent, not `false`, so test for `true`. The field requires Agent SDK v0.3.214 or later.

```typescript
function isCutOff(msg: SDKAssistantMessage) {
  return msg.aborted === true;
}
```